The Model Context Protocol (MCP), an open standard for connecting AI to external systems, is positioned by Anthropic for three audiences. Developers get a standardized way to build integrations once and have them work with any compatible AI. Enterprises gain secure, IT-controlled AI connectivity that scales across their organization. Consumers can connect their favorite tools to AI instantly, with no technical knowledge required.